Shipping large projects in less time is the purpose a Claude Marketplace listing gives for agents that plan and clear a backlog in parallel, scaling to however large the work is. Virtual machines (VMs) for Mac, Windows and Linux let them work on any app or take on any migration, the listing claims. These are the cloud agents of Grok Build, an AI coding platform.